# Revisions of a Stable MCP extension

A Stable extension of the Model Context Protocol (MCP) follows the calendar of the core protocol. SEP-3392 (Extension Lifecycle, created 2026-09-25) has it published as revisions, each keyed to a core protocol revision. A typical layout places a dated snapshot next to a working directory:

```
specification/stable/<name>/2026-07-28/
specification/stable/<name>/draft/
```

The dated snapshot is a published revision, and it is immutable. One exception exists: an editorial fix that leaves the requirements on every implementation unchanged MAY be applied to a published revision at any time.

Proposed changes collect in `draft/`, so implementers can read them before they take effect. They become real only through a new revision, which the extension MAY publish together with the release of a new core protocol revision as Current, or after that release. Approval by an Extension Maintainer, one of the maintainers listed in the repository's `MAINTAINERS.md`, is enough for the new revision. The Core Maintainers do not review it.

Breaking changes follow the same route. They appear only in a new revision keyed to a core protocol revision, and two peers get the extension behavior defined for whichever protocol revision they negotiate. A new revision MUST NOT alter behavior that was already defined for an earlier protocol revision. A client and server that negotiate `2026-07-28` therefore keep the behavior defined for `2026-07-28`, whatever a later revision says.

Because the negotiated protocol revision selects the behavior, a breaking change needs no new identifier. A new identifier comes into use in a single case: when the old behavior and the new behavior must exist side by side under one protocol revision.